**Q: Isn't a flaky connector still better than having none? At least some data comes through.**

Not when it fails without telling anyone. The custom-connector skill in Anthropic's Claude for Manufacturing plugin holds that "A connector that fails silently is worse than no connector." Its argument concerns what people can see. Having no connector produces an obvious gap. A connector that fails silently produces confident, wrong output that looks exactly like a working connection. For that reason the skill tells Claude to say how a connector will break before handing it over, while the customer is still listening.